**Q: I've got four latency tweaks for my Claude API agent. If I measure each one separately, can I add up the savings to get the total?**

No, the effects of latency changes don't simply add, so a sum of separate savings isn't a measurement of the combination. Work in two stages. First, test each tweak alone against your current setup, which shows you which ones help. Then take the ones that helped, apply them together, and measure that combined configuration as well. The combined measurement is the figure to report for the bundle. If many candidate changes compete, or if model choice and the effort setting are in play, consider a systematic search over configurations.